**I moved my Claude Java code to the beta messages builder and wrote `addUserMessageOfBetaContentBlockParams`, since the types all start with Beta. Why isn't that right?**

The method name has no "Beta" in it. On the Claude Java SDK's beta `MessageCreateParams.builder()` (package `com.anthropic.models.beta.messages`, used with `client.beta().messages()`), the call for adding content blocks is `.addUserMessageOfContentBlockParams(...)`, the same name as on the non-beta builder.

Where the prefix does appear is on the items in the list. They are `BetaContentBlockParam` values, for example an image block:

```java
.addUserMessageOfContentBlockParams(List.of(
    BetaContentBlockParam.ofImage(BetaImageBlockParam.builder()...build())))
```

The `...` stands for the image builder calls that you fill in. Rename the method and keep your `Beta`-prefixed block types.